Support staff at an online pottery school report that the class-scheduling agent did something strange on Tuesday. The developer's logs hold only a session ID, and he wants a link that leads straight to that run.

Each Claude Managed Agents session (beta) has a trace on platform.claude.com, and its address is built from the session ID. In TypeScript he can print it as soon as `client.beta.sessions.create` returns the `session` object:

```typescript
console.log(`Trace: https://platform.claude.com/workspaces/default/agents/sessions/${session.id}`);
```

One part of the URL depends on the API key. The `default` segment is correct when the key belongs to the Default workspace. If the key is in any other workspace, `default` must be replaced with that workspace's ID. The school's production key lives in a separate workspace, so he puts its ID in the path and adds the line to his logging for every new session.